**Stopping narration between tool calls**

An agent's plans and notes between tool calls keep users waiting when nobody reads them. A system prompt addition for the Claude API targets that text: "Write no text outside your tool calls: no plans, notes, summaries or explanations. Nobody reads that text, and the customer waits while you write it." The November 2026 latency cookbook named this lever "no commentary". Its eval found no significant latency change for Claude Opus 5.5 at medium effort, which wrote about as much either way. Test accuracy per model, since narration may keep long-horizon tasks on course.